**Q: I'm new to Anthropic's finance repo and saw something called model-update. What is it for?**

It is a skill in the earnings-reviewer agent plugin of the GitHub repository anthropics/financial-services, stored at `plugins/agent-plugins/earnings-reviewer/skills/model-update/SKILL.md`. The "model" in its name means a financial model of a company. The skill's job is to update that model with new data, such as quarterly earnings, management guidance, macro changes or revised assumptions. With the new data in place, it adjusts the estimates, recalculates the valuation and flags material changes. Like the other agent output in that repository, the result is draft analyst work for review by a qualified professional.